An IP portfolio register can need changing for three reasons: someone reports that a filing was made, a connected IP management system holds a newer docket, or an asset's status has shifted. Anthropic's claude-for-legal repository handles each of these with its own sub-mode: manual update, sync from the IP management system, and status change. All three belong to Mode 4 of the ip-legal plugin's portfolio skill, which a user starts with the `--update` flag:

```
/ip-legal:portfolio --update
```